**Q: I'm fairly new to Claude Code. If I send a session to the background while it's working in a git worktree, is there anything stopping a cleanup from deleting that worktree while Claude is still using it?**

There is, as of Claude Code v2.1.248. That release made a session backgrounded with `←` or `/background` hold the `git worktree lock` on its worktree for as long as it runs.

Earlier versions lacked this protection. Before v2.1.248, backgrounding released the lock, so cleanup or `git worktree remove` could remove the worktree out from under the running session. A backgrounded session keeps running without a terminal attached, and you can follow it in agent view (`claude agents`), which is in research preview.